Eligibility criteria, outcomes, study design and contact information for a single trial can be retrieved once the trial's identifier is known, such as "NCT04267848". In Anthropic's clinical-trial-protocol-skill, published in the anthropics/healthcare repository, that identifier is the `nct_id`, and the tool that accepts it is `get_trial_details`, provided by the required clinical trials MCP server alongside `search_clinical_trials`.